**What does the HubSpot connect form in Claude Tag ask for?**

*I like having everything ready before I open a settings page. Do I need to dig up an API hostname for HubSpot along with the credential?*

The token is the only value you have to bring. The connect form for the Claude Tag HubSpot connector has two fields. "Claude's private app token" takes the token of the private app you created in HubSpot. "Allowed websites" comes preset to `api.hubapi.com`, so there's no hostname to look up. The form may also offer to include the HubSpot plugin, and if it does, leave that box selected. You reach the form from Organization settings > Claude Tag > Claude's connectors by clicking **Add** and selecting **HubSpot**.